**Our owner likes editing allowed IPs by hand in claude.ai, and I'd like to script it. Would we end up with two lists? And which of us gets to switch the thing on?**

There's only one list. The IP allowlist Admin API (beta) reads and changes the same ranges that appear on the settings page in the Claude Console or claude.ai, so a range your owner adds by hand is part of what your script reads, and a range your script writes is part of what your owner manages.

Switching is your owner's job. The API can't turn the allowlist on or off. That happens on the settings page, and it takes someone who manages the allowlist, such as an admin or owner. Your script handles the contents of the list.